Workload Identity Federation with Kubernetes lets a pod authenticate to the Claude API using the service account token that Kubernetes projects into it. For Azure Kubernetes Service (AKS), this drops the call to Microsoft Entra: the projected token is presented to Anthropic directly and is never redeemed for an Entra token. The Anthropic-side configuration changes to match. You register the AKS cluster's OpenID Connect (OIDC) issuer as the federation issuer, and your Microsoft Entra tenant is not the issuer on this path.